**How much has the member spent so far?**

A value like `"12050.5"` in a Claude API approval response is a member's spend in the current period, in minor units of the billing currency, and code must accept its fractional part. A `"0"` there can mean the reading is temporarily unavailable. The field is `period_to_date_spend`, and beside it sit the effective limit's `amount`, `currency` and `period`, along with `actor`, `auto_raise`, `scope`, `source` and `spend_limit_id`. The Approve Spend Limit Increase Request endpoint returns them together as `spend_summary`.